**Bids that have lapsed**

An out-of-date price stays visible in Anthropic's claude-for-manufacturing plugin, but it is marked. A buyer comparing bids with `supplier-quote-request` sees a lapsed bid labelled expired, and the skill withholds a recommendation of it until the supplier restates. An estimator using `quote-build` finds an expiry flag on the internal sheet when validity ended before the quote's date. The comparison measures against today instead. Both behaviors depend on the `validity_until` field of the supplier-bid contract.